Receipt of `user.define_outcome` is what starts the agent in a Claude Managed Agents (beta) session, so adding a `user.message` as a kickoff is a mistake. The event sets a rubric-graded goal, and work begins immediately. A single exception covers outcomes with general wording, like "fixes the reported bug", where the agent needs the bug report itself. Put both events in one `initial_events` array for that case, with the `user.message` first and the outcome second.